A list of every attraction in a city is different from a plan that matches one traveler's taste. Someone who wants only exceptional museums and neighborhood restaurants needs the research narrowed to those criteria, then arranged into days with true walking distances, workable timing and fallback choices. Claude handles itinerary requests this way: it gathers current recommendations from the web, keeps what fits the stated preferences, and hands back a document the traveler can edit when plans shift.